**A colleague swears Claude Instant vanished without notice**

*He's using that story to argue against building on the Claude API. Was it really an overnight shutdown?*

His memory doesn't match the dates. Anthropic notified developers using Claude 1 and Claude Instant models on September 4, 2024, that the models would be retired. The retirement followed on November 6, 2024, about two months later. That announcement covered `claude-1.0` through `claude-1.3` and `claude-instant-1.0` through `claude-instant-1.2`.

As a standing policy, Anthropic gives at least 60 days' notice before retiring a publicly released model, and it emails customers who have active deployments of that model on the Claude API. On a cloud platform, even one that Anthropic operates, check which retirement dates apply instead of relying on an email.